Before his team adds a marketing plugin to Claude, Tomasz, the agency's technical lead, likes to know two things: what address the plugin talks to, and whether any part of it runs without someone typing a command.

For the SearchAtlas Toolkit, a plugin on the Claude marketplace, the listing answers both questions. The plugin includes one connector, named Searchatlas, which connects to `mcp.searchatlas.com`. The toolkit's workflows are described as powered by the SearchAtlas MCP. The plugin also includes a hook, a piece that runs on an event, named SessionStart. Its listed behavior is that it runs when a session starts. Tomasz can therefore note `mcp.searchatlas.com` as the connection target and SessionStart as the part triggered by the start of a session.